At a logistics company, Lena installed a Claude Code mod that is meant to supply a settings value, but the value never applies. She starts a session with `claude --debug` and searches the debug log for `settings.read`, the hook through which a mod answers when Claude Code reads settings.

Two lines that name her mod point to different people. If `settings.read hook skipped` follows the mod's name, the hook itself failed, and the error reported on that line is what needs fixing in the code. If she sees `settings.read bypassed by cc-plugin-sec-default` on a line with the mod's name ahead of it, Claude Code's built-in guard skipped the hook. For that case, she asks her organization's administrator to install the mod as one of the organization's mods.